# Design note: how the Claude Tag on-call Access bundle reaches Slack channels

**Scope.** Claude Tag on-call, on the Team and Enterprise plans, which brings Claude into incident response in Slack.

**The unit of access.** Everything Claude uses for incident work (connections, repositories, and skills) travels together in one Access bundle, and that bundle is the organization's on-call. Setup assembles it and attaches it to the channels picked along the way. When a team schedules routines in those channels, for instance a digest of incidents each morning, they run alongside the bundle.

**Channels matched by prefix.** An organization can also set a channel-name prefix, such as `incident-`, so that Claude joins matching public channels by itself. The default is that a matching channel gains the on-call's connections, repositories, and skills once Claude is in it. A channel doesn't qualify for that default if it contains guests or is shared with another workspace or organization. Separately, channels that the organization has turned off or blocked by name are places where Claude does no work.

**Who changes the bundle.** The on-call can be revised later at `claude.ai/oncall`. Outside setup, two roles manage the bundle:

- An Owner can edit it in Give Claude access, set per-channel access, and adjust the monthly spend limit.
- A Claude Tag admin, on the Enterprise plan, can edit the bundle and set per-channel access. This is a member whose custom role sets **Claude Tag Admin** to **Can manage**.